Anthropic's access to customer-owned storage in Enterprise Frontier Safeguards (EFS, in beta) is something you can remove. There is a consequence for Sealed Safety Data, the encrypted prompts, responses, and model reasoning kept in your bucket: requests in the affected workspace may be refused until access is restored. For Amazon S3 and for Google Cloud Storage, remove access by following the "Stop using your bucket" steps in order.